`memory_20250818` is the type string of the memory tool in the Claude API, and the entry's `name` is `memory`. The tool persists state across conversations, which makes it the addition for any agent that has to remember prior sessions. A support agent recalling a customer's earlier issues is one example, and a project assistant tracking decisions made last week is another.

```json
{
  "tools": [{ "type": "memory_20250818", "name": "memory" }]
}
```

Any other tools the agent uses are listed beside `memory` in that same `tools` array.